Privacy mode for Personal Finance is a Claude feature whose availability the Claude changelog announced on December 18, 2026. Personal Finance is a beta feature for individual Claude accounts. With privacy mode, a user can open Personal Finance without showing account balances to everyone nearby. The changelog entry was labeled Beta and filed under the Claude product and the Individual account type.